**`/tasks` and backgrounded MCP tool calls in Claude Code**

`/tasks` is the Claude Code command for following or stopping a Model Context Protocol (MCP) tool call that ran long and moved to a background task. Stopping the task means Claude doesn't get the result, and the server may finish the work anyway. Exiting the session ends the background task. MCP tasks, which are long jobs that a server runs itself through the MCP tasks extension, behave differently on exit: those on a remote server keep running.